Short-lived tokens, a credential carried in a different header, or gateway-specific model IDs each rule out the default provider, even when your model gateway otherwise takes the same requests as the Claude API. For any of these three, switch the self-hosted Claude Managed Agents server's `inference.provider` to `gateway`. Give `inference.gateway.url` the full address of the gateway's Messages route, for example `"https://llm-gateway.example.com/v1/messages"`, and leave out the `{model}` placeholder that the other formats use. The `inference.gateway.format` value for this arrangement is `anthropic-messages`.